Priya maintains a small server that asks the connected client which folders it should work in, and a colleague mentioned that this call is being phased out. She needs a date for her team's roadmap. The call is `roots/list`, part of Roots in the Model Context Protocol (MCP).

SEP-2577, a Final Standards Track MCP proposal created on 2026-04-14, set the deprecation of three features, Roots, Sampling and Logging, for the next MCP specification release. At the time, it planned that release for June 2026. Deprecation under the proposal did not switch anything off: the features stayed functional, and the label told implementers to stop building on them. Priya can note June 2026 as the planned start. She should confirm it against the current MCP specification and its changelog, because the Final proposal is a historical record that does not reflect later protocol changes.